When a Claude Enterprise administrator breaks skill usage out with `group_by[]=product`, the `chat` rows show null for list-price value. The cause is that claude.ai chat lacks request-level attribution, which only Claude Code, Cowork and Office Agent provide. An ungrouped row likewise omits chat and reflects those three products alone, falling to null if none of the usage is attributable. The field that behaves this way is `attributed_list_price`, returned by Get Skill Usage, the beta Claude API endpoint `GET /v1/organizations/analytics/skills`, to keys holding the `read:analytics` scope.